**Q: If I have Claude draft methods text from my bench notes, shouldn't I tell it to fill in any details I forgot to write down?**

Do the opposite if you want a draft you can verify. Claude Academy's AI Fluency for Scientists (beta) course includes a "methods paragraph" among its well-scoped skills, a skill being written instructions that Claude opens when a job matches. It reads:

```
Turn these bench notes into the methods paragraph for this one assay. Use only what is written, and list what is missing.
```

Limiting the draft to what is in your notes means you can check the paragraph against them, and the gaps come back to you as a list. The skill covers a single assay, you write such a paragraph for every assay, and an AI drafts well from notes.